Two backend engineers at a bike-sharing company are sketching a script to confirm that the Access Transparency events they read through the Compliance API were never removed or altered after being committed. They estimate several weeks of Merkle-proof code.

Anthropic already publishes a tool for this job. `axt-verify` (github.com/anthropics/axt-verify) is the open-source verifier for the Access Transparency transparency log, an append-only, signed record of those events kept for each organization. It ships as a single Go binary, and the team runs it on its own infrastructure, so the checking happens on machines they control.

Should they still want their own implementation, the route is to follow Anthropic's documented verification checklist using a tlog-tiles library that supports ECDSA note keys. The transparency log is in beta, Access Transparency is available to eligible customers, and endpoints and response shapes can change during the beta.